**I'm writing error handling for our Claude Code managed settings updater. The HTTP status alone seems too coarse. Where do I find the specific reason?**

Read `error.details.error_code` in the response body. That is where `POST /v1/organizations/claude_code/managed_settings/rbac_group_default` puts its specific codes, for example `settings_document_limit_exceeded` or `sandbox_egress_restricted`. You need that field because five of the endpoint's codes share HTTP status 400, so the status alone cannot tell them apart.

Leave a fallback branch too: like any Claude API method, this one can also return the general HTTP errors. The endpoint, which sets, replaces or clears the default Claude Code managed settings, is part of a beta API for Claude Enterprise organizations only.